**We don't use the Linux JSON file for Claude Desktop. Some devices get a `.mobileconfig`, some a registry policy, and some use a bootstrap server. Can I paste the same `sshConfigs` array everywhere?**

No, the form changes with the delivery method. `sshConfigs` is the key that puts named SSH connections in the Claude Desktop environment picker. In a `.mobileconfig` or a registry policy, write the array as a JSON string rather than as a native array. In a bootstrap response, the configuration that your bootstrap server returns, place `sshConfigs` inside the `codeSurface` object. Plan for one more step with the bootstrap route, because `sshConfigs` is one of the keys that require user consent there.